After each cycling race, a timing company's lap data appears as a JSON resource on its Model Context Protocol (MCP) server. The developer's script reads it, writes a temporary copy to disk, reopens that copy and uploads it to the Claude API.

The temporary copy can go. `mcp_resource_to_file`, one of the client-side MCP helpers in the Anthropic Python SDK, converts an MCP resource into a file object ready for upload. Pass its result to `client.files.upload`, and read the new file's ID from `uploaded.id`.

```python
from anthropic.lib.tools.mcp import mcp_resource_to_file

file_resource = await mcp_client.read_resource(
    uri="file:///path/to/data.json",
)
uploaded = await client.files.upload(
    file=mcp_resource_to_file(file_resource),
)
print(uploaded.id)
```

The code assumes `client = AsyncAnthropic()` and an initialized MCP `ClientSession` named `mcp_client`. Install with `pip install "anthropic[mcp]"` on Python 3.10 or later. To put the resource directly inside a message instead, use `mcp_resource_to_content`.